**Shared proxy settings in an MCP tunnel**

The proxy settings of an MCP tunnel in Claude Enterprise are shared by all routes. They live under `gateway.config` in the chart values, or in `config/mcp-proxy.yaml` on Docker Compose. When you change them for an OAuth authorization server route, keep what your other servers need and reuse any existing `upstream` key. Read a dot in a setting name, such as `upstream.tls.ca_file`, as a nested key. For example, setting `upstream.tls.include_system_cas` to `true` is written as:

```yaml
upstream:
  tls:
    include_system_cas: true
```